**`Anthropic::Streaming::ContentBlockStopEvent` (Anthropic Ruby SDK)**

`Anthropic::Streaming::ContentBlockStopEvent` is yielded when a full `ContentBlock` object has been accumulated from a stream in the Anthropic Ruby SDK, and `event.content_block` holds that block. One exception applies in `client.beta.messages.stream`: with `resumption` enabled and the `resumption-2026-10-08` beta, a response can stop mid-block, and the event then carries an `incomplete_*` block.

```ruby
stream.each do |event|
  case event
  when Anthropic::Streaming::ContentBlockStopEvent
    event.content_block  # ContentBlock
  end
end
```